**Two ways out of `draining`**

`draining` appears in the Admin API once a customer-owned Amazon S3 bucket has been detached from the last workspace that used it with Enterprise Frontier Safeguards (EFS, in beta). Only two actions end it: attaching the bucket again, or deleting its External Storage (Anthropic's record of the bucket). It has no automatic end. The bucket and Anthropic's access to it must both remain until the delete finishes. If deleting the External Storage isn't possible for you, speak with your Anthropic account team before removing that access.